**First try at verifying on Claude failed. Am I locked out now, or do I get another shot?**

You can try again. The Claude identity verification flow gives you multiple attempts. Most failures are resolved by retaking the photo in better lighting or by switching to a different government-issued photo ID, for instance a passport in place of a driver's license.

Before the next attempt, look over the document itself and make sure it is undamaged and clearly legible. The attempts can run out. If you use them all and still can't verify, contact Anthropic through the help form in the Claude Help Center article "Identity verification on Claude".